The maker of a houseplant-care chat app put a cache marker on the user's first message and left it there. Forty turns into a conversation about a drooping fern, almost all of the history is still being processed at full price.

Automatic prompt caching on the Claude API handles a growing conversation. Prompt caching reuses the unchanged start of a prompt up to a point called a breakpoint. To turn on the automatic form, put `cache_control` at the top level of the request, alongside `messages`, and not inside any content block:

```json
"cache_control": {"type": "ephemeral"},
"messages": [
  {"role": "user", "content": "Why is my fern drooping?"}
]
```

The system sets the breakpoint on the last cacheable block and moves it forward as turns are appended, so it never stays stuck on turn one. Some models and platforms lack automatic caching and reject this field.